**Slowing deliveries versus dropping them**

Sofia's MCP server sends sensor alerts by webhook. Under heavy load it first slows deliveries and then discards some events outright. She planned to report both cases with one "slowed down" flag.

The MCP Events extension (SEP-3415, 2026-10-05) keeps them apart. In the `deliveryStatus` object that an `events/subscribe` refresh may return, `throttled` and `retryAfterMs` describe deliveries that are delayed. Both fields are advisory, and a server that does not rate-limit outbound deliveries never sends them.

When protective throttling skips events outright, the server signals a gap and does not use those fields for it. It either returns `truncated: true` or POSTs a `gap` control envelope to the callback URL:

```json
{"type":"gap","cursor":"<fresh>"}
```

Sofia sets `throttled` while deliveries are only late and signals a gap once any event is skipped.